Thinking blocks, the content blocks that hold Claude's reasoning, follow two rules in the token counting endpoint (`messages/count_tokens`). Thinking in the current assistant turn counts toward input tokens. Thinking from previous assistant turns depends on the model. On a model that keeps all prior turns, those blocks are included in the total. On a model that keeps only the last turn, the API strips them and they add nothing.